# Decision guide: which OAuth client option for a Claude custom connector

When you add a remote MCP (Model Context Protocol) server to Claude as a custom connector, the **Add custom connector** dialog includes an **OAuth client** setting. It controls how Claude identifies itself to the server's authorization server. The setting is shown unless your sign-in choice is **API key** or **No sign-in**.

**Start with what Claude selected.** Leave the preselected option in place unless the server's documentation tells you to use another. When you do have to choose, compare the three options below. Each has two possible labels, depending on the form of the dialog you see.

| Option | Other label | Mechanism | Your work | Note |
| - | - | - | - | - |
| **Claude's OAuth client (CIMD)** | **Use Claude's published identity** | The server reads Claude's client details from a Client ID Metadata Document hosted by Anthropic | None | Recommended; the server must support this method |
| **Automatic registration (DCR)** | **Register automatically** | Claude uses Dynamic Client Registration to register OAuth clients as users connect | Claude does the registering | Works with most servers; client registrations accumulate over time |
| **Your own OAuth client** | **Use your own OAuth client** | Claude uses a client ID that you registered with the server | Register the client and enter its ID | Leave the secret blank unless the authorization server requires one |

**If the server supports Client ID Metadata Documents,** CIMD is the recommended option.

**If it doesn't,** DCR works with most servers. Expect the server to gain client registrations as users connect.

**If you have already registered a client with the server,** enter its client ID under your own OAuth client, and fill in the secret only when the authorization server demands it.